Ravi turned on prompt logging to learn which questions his data team asks Claude Code. To his surprise, the answers started filling his event store too, and he only wanted the questions.

Claude Code's OpenTelemetry export records just the response length by default, and `OTEL_LOG_ASSISTANT_RESPONSES=1` adds the text. When that variable is unset, though, Claude Code falls back to `OTEL_LOG_USER_PROMPTS`. Ravi sets it explicitly:

```bash
export OTEL_LOG_USER_PROMPTS=1
export OTEL_LOG_ASSISTANT_RESPONSES=0
```

Events now contain prompts without responses. One exception remains under detailed beta tracing: the `claude_code.llm_request` span still carries model output in `response.model_output`, because that attribute follows `OTEL_LOG_USER_PROMPTS`. Any response text that is exported goes only to the configured OpenTelemetry endpoint, never to Anthropic.